# Worked example: returning to a pull request with Claude Code

A developer on Claude Code 2.1.32 starts a session with an `--agent` value, finishes a feature, and has the session open a GitHub pull request with `gh pr create`. The PR gets number 482. Two days later a reviewer asks for changes.

**Seeing the review state.** On the feature branch, the prompt footer shows a colored dot with a clickable link. This PR review status indicator arrived in 2.1.20 (January 27, 2026) and covered four states of the current branch's PR: approved, changes requested, pending and draft. Here it reports changes requested.

**Finding the session.** No manual linking was needed, because 2.1.27 (January 30, 2026) began linking sessions to PRs automatically when they were created through `gh pr create`. That release also added the `--from-pr` flag, which took either a PR number or a PR URL:

```bash
claude --from-pr 482
```

**Resuming another way.** The developer could also use `--resume`. Version 2.1.32 (February 5, 2026) updated that flag to re-use, by default, the `--agent` value given in the previous conversation, so the agent does not have to be named again.

**Condensing part of the history.** The conversation has grown long, and only some of it needs to stay in full. The developer opens the message selector and picks "Summarize from here", an option that 2.1.32 added for summarizing part of a conversation.

**After the merge.** The footer indicator turns purple, the color that 2.1.23 (January 29, 2026) assigned to merged pull requests.